**The Claude API won't let me set `content-encoding` as a header on my telemetry destination. I figured I'd spell it `content_encoding` to get around that. Will it work?**

It won't. The Claude API rejects reserved names in the `headers` map of an OpenTelemetry telemetry destination, and for this check `_` in a name counts as `-`. So `content_encoding` is treated as `content-encoding`, which starts with the reserved prefix `content-`.

Examples of reserved names on `POST /v1/organizations/telemetry_destinations` are `host`, `cookie`, and `user-agent`, along with names that start with `content-`, `proxy-`, `x-forwarded-`, or `anthropic-`. The underscore rule applies to these too, so `user_agent` and `x_forwarded_for` are rejected. The map typically carries your collector's authentication header, such as `authorization`.